**Setting formality for Claude's court filings and client deliverables**

Claude can be guided in two ways when its output is meant for court filings or client deliverables. The lawyer can specify the level of formality needed, or can provide template documents from the law firm. Direction of this sort matters because Claude's output may otherwise default to more casual formatting. Dates, citations and quotes still require verification before use in filings.